**Q: Claude showed me a card with suggested settings for my Claude Code cloud environment. Accepting is just a preview, right?**

No. Accepting the card saves its settings to the cloud environment, the configuration your cloud sessions run in. Read the proposal before you accept.

Pay particular attention to any setup script on the card. That script runs before Claude starts working, and it runs as root. Also look for credentials: if the card contains a key, token, or password that you don't want the commands Claude runs to be able to read, decline it. The card is how Claude presents a proposal whether you used **Set up with Claude** for a new environment or asked for a change to a personal one from a cloud session.